**Turning Zoom GraphQL errors into JavaScript exceptions**

Since Zoom's beta GraphQL API reports failures inside the response body, JavaScript code needs to inspect the parsed JSON to raise an exception. One approach checks for a non-empty `errors` array, writes the first entry's message and `extensions?.code` to `console.error`, and throws `new Error(error.message)`. With no errors present, the caller receives `result.data`. The partner-built Zoom plugin in anthropics/knowledge-work-plugins shows this in its GraphQL reference under the function name `safeQuery`.

```javascript
async function safeQuery(query, variables) {
  const response = await fetch('https://api.zoom.us/graphql', {
    method: 'POST',
    headers: {
      'Authorization': `Bearer ${accessToken}`,
      'Content-Type': 'application/json'
    },
    body: JSON.stringify({ query, variables })
  });
  
  const result = await response.json();
  
  if (result.errors && result.errors.length > 0) {
    const error = result.errors[0];
    console.error(`GraphQL Error: ${error.message}`);
    console.error(`Code: ${error.extensions?.code}`);
    throw new Error(error.message);
  }
  
  return result.data;
}
```